# Loud and quiet problems on Claude message threads

Message threads (beta, header `message-threads-2026-08-12`) let a Messages API client create a conversation once and then continue it by sending only new messages. Some thread problems announce themselves, and others show up only if your code looks for them.

**Loud: changing whether `fallbacks` is present.** With server-side fallback on the Claude API, a continue request that adds or drops `fallbacks` relative to the create request returns a 400 error with the code `thread_fingerprint_mismatch`.

**Loud: output that misses your schema.** This is rare. On models later than Claude 5.5, the response can stop with `schema_enforcement_failed`, or a stream can end in an `error` event if it already sent part of a strict tool call. Run none of that response's tool calls, and don't continue the thread even if the API stored the response.

**Quiet: a fallback model answered.** The response arrives as usual. After ruling out a `stop_reason` of `"refusal"` or `"schema_enforcement_failed"`, look in `usage.iterations` for a `fallback_message` entry. On a stream, that entry comes in the final `message_delta` event. With no entry, the thread continues normally.

**Quiet: a fallback model was skipped.** When the API can't rebuild the conversation for a fallback model, it skips the model with no error, as might happen to Claude Sonnet 5.5 on a Claude Sonnet 5.6 thread. A refusal from the requested model is returned if no fallback is left. Sending the full conversation without a thread is how you reach the skipped model.

**Quiet: the SDK thread helper kept a bad response.** The helper discards a refused turn and starts a new thread on its next turn by itself. A schema-mismatched response is different, because the helper can keep it. If its params end with that `assistant` message, remove it from `messages` before creating the new thread.